**Q: I'm plotting our competitors on a two-axis chart. What dimensions does Anthropic's competitive-brief skill suggest?**

Five common axes appear in the competitive-brief skill, which belongs to the product-management plugin in Anthropic's knowledge-work-plugins repository. They are meant for a landscape map, a chart that positions competitors on meaningful dimensions:

- Breadth vs depth, meaning a suite or a point solution
- SMB vs enterprise, meaning the market segment a company focuses on
- Self-serve vs sales-led, meaning its go-to-market approach
- Simple vs powerful, meaning product complexity
- Horizontal vs vertical, meaning general purpose or industry-specific

The skill advises picking whichever axes reveal strategic positioning differences relevant to your market. Its reasoning is that "the right axes make competitive dynamics visible."